**How can I find out how many tokens my PDF will use?**

*I'm new to the Claude API and working in Python. I have a PDF on disk that I want summarized, and I'd like to know its size in tokens first.*

Read the file as bytes, base64-encode it, and send it to `client.messages.count_tokens` inside a `document` content block. Include your instruction as a `text` block in the same user message, so that the count covers both.

```python
import base64
import anthropic

client = anthropic.Anthropic()

with open("/path/to/document.pdf", "rb") as pdf_file:
    pdf_base64 = base64.standard_b64encode(pdf_file.read()).decode("utf-8")

response = client.messages.count_tokens(
    model="claude-opus-5-6",
    messages=[
        {
            "role": "user",
            "content": [
                {
                    "type": "document",
                    "source": {
                        "type": "base64",
                        "media_type": "application/pdf",
                        "data": pdf_base64,
                    },
                },
                {"type": "text", "text": "Please summarize this document."},
            ],
        }
    ],
)

print(response.json())
```

The estimated total arrives as `input_tokens`, for example `{ "input_tokens": 2188 }`.